Reviewing a week of sessions from a wine shop's pairing assistant, the developer sees Claude returning to `reference/house-style.md` again and again, while `reference/glassware.md` is never opened.

The assistant uses an Agent Skill, where Claude reads the main `SKILL.md` when the Skill becomes relevant and additional files only as needed. How often each file gets opened is a useful signal while iterating.

Repeated reading of one file is called overreliance. It is a reason to consider whether that content belongs in the main `SKILL.md` instead, so the developer weighs moving the style rules there.

A bundled file that Claude never accesses is ignored content, and it has two possible explanations. The file might be unnecessary, or it might be poorly signaled in the main instructions. The developer either drops the glassware file or makes `SKILL.md` point to it more clearly.